A new hire on an analytics team is asked to package a recurring task so Claude can handle it, and she doesn't know what to do first or when she is finished.

The skill-creator skill, in the financial-analysis plugin of Anthropic's financial-services GitHub repository, lays out a six-step process for creating a skill, a package built around a SKILL.md instruction file:

1. Understand the skill with concrete examples.
2. Plan reusable skill contents (scripts, references, assets).
3. Initialize the skill by running init_skill.py.
4. Edit the skill by implementing resources and writing SKILL.md.
5. Package the skill by running package_skill.py.
6. Iterate based on real usage.

The steps are to be followed in order, and one is skipped only if there is a clear reason it does not apply. She begins by gathering examples of real requests, well before running any script or writing SKILL.md.